Before a design meeting, a solutions architect named Kwame is asked a simple question by his manager: if the company links Claude to its inventory service, what basic building blocks does that link consist of? He wants a short and correct answer.

The relevant standard is the Model Context Protocol (MCP). It has three core primitives, meaning the fundamental pieces that it is built around: tools, resources, and prompts. These three are what connect Claude to external services, such as the inventory service Kwame has in mind. To go beyond naming them, he can take the Claude Academy course Introduction to Model Context Protocol, which covers all three primitives while building MCP servers and clients from scratch with the Python SDK in about 1 hour.